**Q: Claude Agent SDK, new container, returning user. What's the code to pick up their old session?**

Resume by session ID with a shared `SessionStore` attached, which is the core of the hybrid session pattern. Look the ID up in your database by user. The store holds transcripts and can be an object store, key-value store, database, or your own adapter.

TypeScript:

```typescript
import { query, type SessionStore } from "@anthropic-ai/claude-agent-sdk";

declare const userInput: string;
declare const sessionId: string;
declare const sessionStore: SessionStore;

for await (const message of query({
  prompt: userInput,
  options: { resume: sessionId, sessionStore },
})) {
  // ...
}
```

This uses top-level `await`, so save it as `.mts` or set `"type": "module"` in `package.json`.

Python:

```python
from claude_agent_sdk import query, ClaudeAgentOptions, SessionStore
import asyncio

user_input: str = ...
session_id: str = ...
session_store: SessionStore = ...


async def main():
    async for message in query(
        prompt=user_input,
        options=ClaudeAgentOptions(
            resume=session_id,
            session_store=session_store,
        ),
    ):
        ...


asyncio.run(main())
```